**Briefing: the license behind the CWE data in the Claude Security plugin**

*Subject.* The Claude Security plugin for Claude Code, which runs security scans inside a Claude Code session, includes data derived from Version 4.20 of the Common Weakness Enumeration (CWE) catalog. The MITRE Corporation publishes that catalog at https://cwe.mitre.org/.

*Governing terms.* The data is used under the CWE Terms of Use, found at https://cwe.mitre.org/about/termsofuse.html. The plugin's third-party notices reproduce the license passage because those terms require it.

*What MITRE permits.* In the passage that the notices quote, MITRE states: "CWE™ is free to use by any organization or individual for any research, development, and/or commercial purposes, per these CWE Terms of Use." The grant that follows is a non-exclusive, royalty-free license from The MITRE Corporation covering research, development and commercial purposes.

*What MITRE requires.* Copying comes with a condition. The quoted terms say: "Any copy you make for such purposes is authorized on the condition that you reproduce MITRE's copyright designation and this license in any such copy." Two items therefore have to travel with a copy, the copyright designation and the license itself.

*What the plugin's notices contain.* Both items appear in `plugins/claude-security/NOTICE.md`. The license text is set out as a quotation, and the line after it gives the designation "Copyright © 2006–2026, The MITRE Corporation." That same line records that CWE is a trademark of The MITRE Corporation.